Working from a saved API request, a developer at a catering company translates each JSON field into Terraform syntax line by line. The simple values go across easily. The nested object that controls how Claude behaves around Slack guests is the one she's unsure about.

A literal copy is the wrong approach there. Claude Tag settings that are objects in the API, `guest_policy` among them, take a different form in Terraform. The reference to check is the Terraform Registry page for the `anthropics/anthropic` provider, which lists each resource's arguments and attributes: https://registry.terraform.io/providers/anthropics/anthropic/latest/docs.

Skipping the field is no safe shortcut. Terraform clears `guest_policy` when it's left out of `settings`, and clearing a value of `restrict` can let Claude answer while a Slack guest is in the channel. The Claude Tag API is in beta and available to Claude Enterprise organizations only.